A backend developer exports transactions from an internal database and uploads the CSV to TRES Finance. The data is all there, but the upload fails and says columns are missing, including ones she is sure she included.

The cause is the column names. According to the tres-upload-tx-header-validation skill in the TRES Finance plugin for Claude Code, TRES checks the header row of a bulk transaction upload against human-readable display names, written with spaces and title case. It does not check against snake_case keys, the lowercase, underscore-joined style of `asset_identifier`. With the wrong names, the upload fails with:

```
Missing required column(s): Year, Month, Day, Time, Organizational Wallet, Participating Wallet, Network, Direction, Financial Action, Asset Identifier, Amount, Fiat Currency, Transaction Hash, Transfer ID, Function Name, Method ID
```

Her fix is to rename the headers to the display names, so `asset_identifier` becomes `Asset Identifier`.